**I deleted my widget, so everything it sent to Claude is erased too, correct?**

No. Deleting a custom Claude for iOS widget doesn't erase the requests it already sent to Claude. Those requests are kept according to Anthropic's data retention practices even after the widget is gone. That includes safety checks, which Claude can run on a widget's actions.

What deletion does remove is the widget itself and the data you entered in it, such as counts and lists. The Claude Help Center article "How long do you store my data?" covers retention in more detail. Custom widgets, which Claude builds in a chat, are in beta on Pro, Max, and Ultra.